**Choosing the smallest edit that reaches the team's position**

Changing "twelve (12)" to "twenty-four (24)" alters one word, so it comes before any phrase-level edit. Turning "paid by the Buyer" into "paid and payable by the Buyer" alters a phrase, which is preferred to rewriting the sentence. A compound condition can be split with "(a)" and "(b)" so that the subclause is restructured and the sentence survives. A sentence gets replaced before a full clause does. This ladder, aimed at the least change that achieves the team's playbook position, comes from the `vendor-agreement-review` skill in Anthropic's claude-for-legal commercial-legal plugin.